**Q: I've been doing security for years, and I'm torn between two controls for an agent deployment. One caps how often an action can happen, and the other takes the action away entirely. Is there a rule of thumb?**

Anthropic's guide on Zero Trust for AI agents gives one: "When in doubt, prefer a control that removes a capability over a control that throttles it." By that advice, the control that takes the action away is the one to choose. The preference fits the guide's "impossible, not tedious" test, which asks whether a control makes an attack impossible or just tedious. The guide counts rate limits among friction-based mitigations that degrade significantly against adversaries who grind through tedious steps at scale.